Listing, creating, getting, updating or deleting service account members of a Claude API workspace, through the paths under `/v1/organizations/workspaces/{workspace_id}/service_accounts`, cannot be done with an Admin API key. The caller instead obtains a token, either by running `ant auth login --scope org:admin` or through a workload identity federation rule (WIF, covered in Anthropic's guide "Manage WIF with the Admin API"). The credential that all five endpoints require is an OAuth access token with the `org:admin` scope.